**Q: I'm poking around the Zoom plugin for Claude and wondering whether it has anything on Zoom's AI meeting features for a Windows desktop app. Does it?**

It does. The Zoom plugin in Anthropic's knowledge-work-plugins GitHub repository (under `partner-built/zoom-plugin`) includes a Zoom Meeting SDK for Windows example on AI Companion features, at `skills/meeting-sdk/windows/examples/ai-companion.md`. The example centers on `IMeetingAICompanionController`, which provides what it calls Level 3 sub-helpers for AI-powered meeting features. These helpers sit beneath the controller, which is itself obtained from `IMeetingService`. Two features are covered. Smart Summary produces AI-generated meeting summaries, and AI Query lets users ask questions about meeting content and get AI-generated answers. The sample code is written in C++.